**Seeing what Claude Code is about to put in a file**

To inspect the destination and the text of a file before Claude Code creates or overwrites it, read two values from the JSON that a PreToolUse hook receives ahead of the tool call. The destination is in `tool_input.file_path` as an absolute path, and the text is in `tool_input.content`. The tool that sends this pair is `Write`.

On Windows the path uses backslashes, so a forward-slash check such as `/src/` never matches until the separators are normalized:

```json
"tool_input": {
  "file_path": "C:\\project\\src\\index.ts",
  "content": "..."
}
```